**The six `incomplete_` types in Resumable Messages**

`incomplete_text`, `incomplete_thinking`, `incomplete_connector_text`, `incomplete_tool_use`, `incomplete_server_tool_use` and `incomplete_mcp_tool_use` are the types that an item of `incomplete_content` can have. That list is where a response under Resumable Messages (a Claude Platform beta) shows the block it didn't finish. More types can be added. `redacted_thinking` has no counterpart among them: when a response stops inside a `redacted_thinking` block, `incomplete_content` is empty.